Before a board meeting, a founder of a logistics startup faces three open questions: what to charge, how to describe the product, and who else is chasing the same buyers. All three fall within the strategy and research work that Claude can delegate through the Revnu connector to Revnu, an AI growth agent. On the strategy side, the connector's listing names growth and marketing strategy, positioning, messaging and pricing. On the research side, it names market and competitor research and researching potential customers. So the founder's pricing question, wording question and competitor question can each be handed over from Claude, and so can a look into which companies might buy. He asks in plain words, and Revnu does the work and reports back in the conversation.